**We just got a Claude Team plan and I noticed a box for organization instructions. I'm not sure what belongs in there. What kind of thing is it meant for?**

Organization instructions on Claude Team and Enterprise plans are custom instructions that an Owner or Primary Owner sets for everyone in chat, Claude Cowork, and Claude Code. They're intended for four kinds of content: communication standards, formatting requirements, compliance guidance, and domain-specific context.

A useful test is whether the rule should hold in every conversation, no matter who is asking. Response formatting standards, tone requirements, and organization-wide context pass that test, and those uniform behaviors are where organization instructions work best. "Use bullet points for lists with three or more items" is a good fit because it makes sense for any person on any topic.